Wedding planners use an assistant that gets very different requests: check one caterer's contract, compare eighty venues, or draft a timeline that deserves a second opinion. Its developer asks what options a single agent has for getting help.

In Claude Managed Agents (beta, header `managed-agents-2026-04-01`), the agent that a session runs can hand work to other agents in two ways. Using subagents, it delegates a task itself and reads the report that comes back, which suits the contract. Using dynamic workflows, it writes a program that runs many agents in the background and combines their results, which suits the venues. Separately, it can keep the work and consult an advisor model for guidance, which suits the timeline.

The `multiagent_20261001` type of the `multiagent` block allows all three. Amazon Bedrock offers neither that type nor advisor models.